**`compartment_id` in `anthropic_workspace`**

`compartment_id` is a read-only String on the Anthropic Terraform provider's `anthropic_workspace` data source, and it identifies the Workspace's encryption compartment. How it is used depends on the cloud. When an AWS KMS customer-managed encryption key (CMEK) that isn't bound to a user profile is configured, the value is referenced in the KMS key-policy condition so that the key is scoped to this compartment. On GCP and Azure, Anthropic enforces the compartment binding automatically, and the key configuration does not need to reference the value.